`contact-center/ios` is a skill in the partner-built Zoom plugin, a Claude plugin for planning, building and debugging Zoom integrations. It lives in Anthropic's `anthropics/knowledge-work-plugins` GitHub repository at `partner-built/zoom-plugin/skills/contact-center/ios/SKILL.md`. The skill covers the Zoom Contact Center SDK for iOS. Its description says to use it for native iOS chat, video, ZVA and scheduled callback integrations, along with app lifecycle bridging, the rejoin flow and callback handling.